**Decision Guide: Which Saga Feature Fits the Need**

Saga — Project Tracker for AI Agents, a plugin in the Claude marketplace, is a project tracker that AI agents use through tool calls. This guide matches common needs to the features that its listing describes.

**One task has to wait for another.** Use a task dependency. Dependencies express sequencing, and Saga blocks and unblocks tasks automatically.

**The reasoning behind a task should be kept with it.** Use comments, which are threaded discussions on tasks intended as decision trails. The tools are `comment_add` and `comment_list`.

**A decision, some context, meeting notes or a blocker needs recording.** These four kinds of content are what the notes system is for, and its tools include `note_save` and `note_list`. Decisions therefore fit both features, and the difference is that comments are threads on a task.

**The same group of tasks keeps recurring.** Use a template, Saga's term for a reusable task set with variable substitution. The tools `template_create`, `template_list`, `template_apply` and `template_delete` manage templates.

**A history of changes is needed.** The activity log provides it. Every mutation, meaning every change to the data, is tracked automatically.

**The project has to be backed up or moved.** Use import and export. Saga handles a full project as JSON, and the listing gives backup and migration as the two purposes.